After talking through an onboarding flow with Claude, a user can type "Mock up the onboarding flow we just discussed" and get a design built next to the chat. Choosing Output > Design in the message box leads to the same feature. A user who prefers to begin from a template goes to the Artifacts tab and selects a Design one, using the "New" button at the top right if none are listed. All of these routes open Claude Design, Claude's tool for visual work.